**Side by side: the two hill-climb report builders**

A hill-climb, as run by the claude-api skill's `/claude-api hillclimb` command, improves a Claude-powered app round by round against a fixed eval. A *flow* is one such effort, stored under `.claude/hillclimb/<flow>/`, and a *trace* is the recorded transcript of an eval case. Two builders can turn a flow into a report, and they differ as follows.

| | Full viewer (`build-report.mjs`) | Lite builder (`build-report-lite.mjs`) |
|---|---|---|
| Overview | Exec-summary table and trend charts | Summary table |
| Detail | Side-by-side transcript comparison, per-round diffs | Per-case rows with the primary metric per round |
| Access to traces | Transcripts rendered in the page | A link to each trace file |
| `trajectory/scores.tsv` | Written | Written |
| `--check` flag | Yes | No |
| `--index` flag | Yes | No |
| Adapter for a run directory of a different shape | Yes | No |

The full viewer packs its tables, charts, comparisons and diffs into one self-contained `report.html` in the flow directory.

Because the builders present transcripts differently, the per-round trace check differs too. With the full viewer, open one transcript and confirm that it appears as distinct turn cards. A single blob of text fails the check. With the lite report, follow one trace link and confirm that the file is a JSON list of `{role, content}` turns.

Full-viewer users have an additional tool for this. Running `build-report.mjs <flow> --check` flags the common trace-format mistakes without rendering anything. The last three rows of the table are full-viewer features, so a developer who has only the lite builder inspects the linked trace file directly.